Automated browser testing is available as an option when an SAPUI5 or OpenUI5 app is being modernized. It comes through an integration with Chrome DevTools MCP, where MCP stands for Model Context Protocol, and using it is not mandatory. The plugin that offers this optional integration is UI5 Modernization, listed in the plugin marketplace on claude.com.